Default Attack Surface Reduction, a stage in the attack-surface-analysis skill of Anthropic's Claude Security plugin, explains why it builds reachability gates instead of reporting bugs. A vulnerability report, it reasons, removes one bug. A gate that cuts off reachability puts every bug in the gated code out of an attacker's reach, including bugs nobody has found yet. The stage names its highest-leverage targets as complex code that can move from pre-authentication to post-authentication reachability, or from 0-click to 1-click.